**Code review: a Claude Opus 5 settings file**

A pull request adds these Python constants for Claude Opus 5. The variable names belong to the application.

```python
MODEL_ID = "claude-opus-5"  # every platform
MAX_OUTPUT = 300_000        # every request
CACHE_WRITE_PER_MTOK = 6.25
CACHE_READ_PER_MTOK = 0.50
```

**`MODEL_ID`.** This string is right for the Claude API, Microsoft Foundry, Claude Platform on AWS, and Claude Models on Google Cloud in both the Google managed and Anthropic managed forms. It does not cover Amazon Bedrock, which uses `anthropic.claude-opus-5`, or Amazon Bedrock (bedrock-runtime), which uses `global.anthropic.claude-opus-5`.

**`MAX_OUTPUT`.** The 300k figure is a beta limit that applies on the Message Batches API with the `output-300k-2026-03-24` beta header. Synchronous Messages API calls to Claude Opus 5 are limited to 128K output tokens.

**Cache prices.** Prompt caching on Claude Opus 5 has two write prices per million tokens: $6.25 for the 5-minute cache and $10 for the 1-hour cache. The $0.50 read price is correct. The file should also record the minimum cacheable prompt length of 512 tokens.

The revised price, ID and header constants are:

```python
MODEL_ID = "claude-opus-5"
BEDROCK_ID = "anthropic.claude-opus-5"
BEDROCK_RUNTIME_ID = "global.anthropic.claude-opus-5"
BATCH_300K_BETA = "output-300k-2026-03-24"
CACHE_WRITE_5M_PER_MTOK = 6.25
CACHE_WRITE_1H_PER_MTOK = 10.00
CACHE_READ_PER_MTOK = 0.50
MIN_CACHEABLE_TOKENS = 512
```

The output limit also needs separate synchronous and batch values.

**Model choice.** Claude Opus 5, released July 24, 2026, has the status Active (legacy). It remains available, so this does not block the merge, but a follow-up ticket should consider migrating to Claude Opus 5.6, the current Opus model.